**Do `background_tasks` and `session_crons` in Claude Code's SubagentStop input list what the subagent itself has running?**

No. A `SubagentStop` hook does receive both arrays, the same `background_tasks` and `session_crons` that `Stop` hooks get, but their scope is the parent session and not the subagent that just finished.

```json
{
  "hook_event_name": "SubagentStop",
  "agent_id": "def456",
  "agent_type": "Explore",
  "background_tasks": [],
  "session_crons": []
}
```

Read any entries as the state of the main session. An entry appearing there doesn't tell you that it belongs to the subagent named in `agent_id`.